**My new laptop says "Fast mode unavailable due to network connectivity issues" in Claude Code, but my coworkers on the same network use it daily. How is that possible?**

Your coworkers are probably relying on a cached result. On the Anthropic API, Claude Code checks your organization's access to fast mode (the faster, higher-cost configuration behind `/fast`) with a request to `api.anthropic.com`. The message you see means that check failed, for example because the network blocks that host, and your requests run at standard speed.

Once a check has succeeded, Claude Code keeps working from the cached result, which is why a blocked check mostly affects new installations like yours. Allowlisting direct egress to `api.anthropic.com` or setting `CLAUDE_CODE_SKIP_FAST_MODE_NETWORK_ERRORS=1` restores fast mode.